Claude Managed Agents is a stateful resource: the transcript of each session persists until you delete it. For that reason it sits outside legacy zero data retention (Legacy ZDR), the Anthropic arrangement that avoids storing prompts and responses at rest after an API response is returned, except where needed to comply with law or combat misuse. Self-hosted Claude Managed Agents is the exception to this exclusion, since in that setup you store the transcripts yourself.